Three kinds of call are rejected before December 14, 2026 when they come from a `limited` cloud sandbox in the Claude Managed Agents beta: memory store and memory writes through the Claude API, creating or updating an `mcp_oauth` vault credential with a `refresh` block, and validating an `mcp_oauth` credential. Every other listed error arrives in stages starting on that date, so move those calls even while they keep working. The three early cases carry the marking "already fails".